Measured results were removed from the write-up of the as-tool example run in anthropics/single-agent-loop-kit, so readers print them from the recorded results. For the four additional reps of t01 and t10, change into `examples/support-desk` and use:

```bash
python3 ../../skill/scripts/compare.py example-run/as-tool/results baseline-t01-t10 v1-t01-t10
```

The two complete runs are set side by side with:

```bash
python3 ../../skill/scripts/compare.py example-run/as-tool/results baseline v1
```

Both commands call the kit's `compare.py` script.